Lena's research app checks that a Claude model supports web search before offering it, yet her searches are still rejected. The model check was correct but does not cover everything.

In the Claude API's beta Models API (`GET /v1/models`), `capabilities.server_tools` describes two server tools, web search and code execution. Its `supported` flag is true when the model supports at least one of the two, so Lena should read the specific `web_search` or `code_execution` entry instead. Each of those is true when at least one version of the tool is supported, which does not mean every version is. Support by the model also does not override organization settings: a supported tool can still be rejected, for example when an admin has turned web search off. Lena asks her admin about that setting next.